Instant Apps is a Tasklet feature that lets agents generate live, interactive web applications on the fly, connected to the user's real data. A user can ask for a marketing dashboard and have one built in minutes, wired to their real accounts. The feature depends on Claude's code generation to produce functional UI rather than static output, which CEO Andrew Lee said earlier models could not do. Lee saw Instant Apps and computer use as the areas where Claude's latest models pulled furthest ahead; Tasklet then used Claude Sonnet 4.6 and Claude Opus 4.6.